**`stop_reason.type` decides whether the loop ends**

`stop_reason.type` on a `session.status_idle` event tells a stream reader whether to stop. On a self-hosted Claude Managed Agents server, the value `requires_action` means the session has paused for a tool call, so the reader keeps going. Build on a loop with this check rather than on the first example in the hosted Session event stream guide, which closes the stream at any pause. In Python, where `stream` comes from `client.beta.sessions.events.stream(session_id)`:

```python
for event in stream:
    match event.type:
        case "session.status_idle":
            if event.stop_reason.type != "requires_action":
                break
        case "session.status_terminated":
            break
```